One line in a log names `169.254.169.253`, and the on-call engineer for a restaurant-menu agent has no idea what lives at that address or why a sandbox won't start because of it.

It's Amazon VPC's DNS. In self-hosted Claude Managed Agents on Kubernetes, a sandbox runs startup checks and doesn't start if it can connect to an address that should be blocked. With `egress.mode` set to `closed` or `gateway`, the checks include these DNS addresses, each on TCP port 53:

| Destination | Addresses |
| --- | --- |
| NodeLocal DNSCache | `169.254.20.10` |
| Google Cloud's DNS | `169.254.169.254` |
| Amazon VPC's DNS | `169.254.169.253`, `fd00:ec2::253` |
| LocalDNS on Azure Kubernetes Service (AKS) | `169.254.10.10`, `169.254.10.11` |
| Azure's DNS | `168.63.129.16` |

Matching the logged address to a row shows which resolver the pod can still reach. If a network policy or host firewall rule of your own opens it, exclude sandboxes from that rule.